# Case notes: three small admin edits with wider effects in Claude for Government

An administrator planned three tidy-up edits in the Claude for Government Admin Console and asked a colleague to check them against the November 2026 releases.

**Edit one: rename a connector from `tickets` to `Tickets`.** The console accepts this, because release 2026.11.06.1 allowed capital letters in connector names. The colleague pointed out that changing only the capitals can reset members' tool choices for that connector and ask them to connect again. Compliance API connector events would also include `display_name` with the typed name, which they do when a name has capitals. The administrator decided to tell members before renaming.

**Edit two: add the first group mapping to an Anthropic-managed seat tier.** A group mapping assigns a directory group to a seat tier. The effect can reach people outside the group. Release 2026.11.04.1 changed the confirmation to warn that members already on such a tier who are not in a mapped group may be moved to a different seat tier when a group is first mapped to it. The administrator listed the tier's unmapped members before saving.

**Edit three: move one mapped member to another tier by hand.** The colleague advised against relying on it. Release 2026.11.02.1 updated directory sync so that a seat tier or role set by an admin against a mapping usually returns to the mapped value sooner, with a primary owner role as the exception. There is a further case to watch: if the mapped tier has no free seat, the member stays on the tier the admin set, and a member waiting for a seat can take the seat they left.